Getting a competitive brief or a vendor shortlist out of market research has traditionally required a customer to read long reports first. IDC customers now have another route: they tell Claude which market, strategy or purchase occupies them and receive finished analysis in return, resting on the forecasts and data of IDC Research (IDC). The component that delivers this analysis is the IDC Quanta MCP connector for Claude.